**Q: Go service here, plus a C# one, both already on the Claude tool runner. How do we add a human sign-off before destructive calls?**

**A:** The preferred design is a manual agentic loop, meaning you write the request, tool execution and `tool_result` steps yourself. There you check for approval inline, just before invoking the function.

If you keep the tool runner (beta), which executes tools automatically, you have to gate in the way each SDK allows. In Go, put the check inside the tool's handler, because `AppendMessages` doesn't take over from the loop. In C#, put it inside `Run` and return a "user declined" result when the person says no; calling `runner.PushMessages(...)` does not stop the function from running. Other languages have their own rules, so don't assume one SDK's pattern carries over.